**Two spans with one name for a single Claude request**

A trace can show `anthropic.messages.create` twice for one request when both Claude SDK tracing and a Console telemetry destination (both beta OpenTelemetry features; destinations cover the Claude API only) are on. The name cannot distinguish them, and neither can `anthropic.request.id`, since both carry the same value. Check span kind or service instead. Kind CLIENT under your application's `service.name` means the SDK emitted it inside your process. Kind SERVER with `service.name` set to `claude-platform` means the Claude API emitted it on Anthropic's side.